**Q: New to this. Is Claude Code only for computers, or can I hand it work from my phone when I'm out?**

You can use Claude Code from a phone. Download the Claude app for iOS or Android and tap the Code tab.

If you use Apple hardware, there is a second route: an iMessage plugin that lets you send tasks to Claude Code from any Apple device. Install it with this command:

```
/plugin install imessage@claude-plugins-official
```

The part after the `@` names the marketplace, and `claude-plugins-official` is the official one in which the iMessage plugin ships. On Android, the Code tab in the Claude app is the option to use.